A sandbox has to be running before there is anything to inspect, so the check of a new `runc` configuration in self-hosted Claude Managed Agents on Kubernetes opens with running a session. `runc` here is the standard container runtime. With the sandbox started, the operator looks at two things, the RuntimeClass and the sandbox pods, using a pair of `kubectl` commands:

```bash
kubectl get runtimeclass runc
kubectl -n cma get pods -l anthropic.com/role=sandbox \
  -o custom-columns=NAME:.metadata.name,RUNTIME:.spec.runtimeClassName,NODE:.spec.nodeName
```